**Refusals in Message Batches under Resumable Messages**

Refusals fall outside what the Resumable Messages beta can do in a Claude Message Batch, in two ways. A refusal that occurs inside a batch comes with no resumption token, so there's nothing to send back for it. A refusal on `/v1/messages` can return an `available_on_other_model` token, used to retry on another model, but a batch doesn't accept that token. It has to be sent to `/v1/messages`.